**Go SDK, Claude Managed Agents: `client.Beta.Sessions.Events.Stream` doesn't exist. Is streaming missing in Go?**

Streaming is there under a different name: `client.Beta.Sessions.Events.StreamEvents`. Capitalizing Python's `stream` gives the wrong identifier for this method.

Session events in the Managed Agents beta have three operations:

| Purpose | Python / TypeScript | Go |
| --- | --- | --- |
| List events | `client.beta.sessions.events.list` | `client.Beta.Sessions.Events.List` |
| Send events | `client.beta.sessions.events.send` | `client.Beta.Sessions.Events.Send` |
| Stream events | `client.beta.sessions.events.stream` | `client.Beta.Sessions.Events.StreamEvents` |

The Go SDK repeats this naming for the events of a session thread, where the streaming call is `client.Beta.Sessions.Threads.Events.StreamEvents`.